To get a warehouse-inventory chatbot working quickly, a developer allowed every IAM role in the AWS account to sign in to Claude. Only one role runs the chatbot, and a reviewer asks whether the wildcard should stay.

It should be narrowed. The setting sits in a federation rule of Workload Identity Federation (WIF), which maps AWS-signed STS tokens to an Anthropic service account for Claude API access. The rule's `subject_prefix` is matched against the role ARN in the token's `sub` claim. A rule should be as specific as the workload allows and match the exact role ARN:

```json
"subject_prefix": "arn:aws:iam::123456789012:role/inventory-chatbot"
```

A broader value such as `arn:aws:iam::123456789012:role/*` is appropriate only if multiple IAM roles should map to the same Anthropic service account. The chatbot has a single role, so the exact ARN replaces the wildcard.